**Do group scopes require a key that spans all organizations?**

*A colleague insists that only a parent-level key can manage Claude Enterprise groups through the Admin API. We only run one of the organizations. Are we stuck?*

Your colleague is mistaken. A key for one organization can hold both group scopes, `read:rbac_groups` for the `GET` endpoints and `write:rbac_groups` for `POST` and `DELETE`. Such a key reaches the groups available to that organization.

The difference lies in reach. Groups belong to the parent organization and every organization under it, and a key that works across all organizations reaches every group. Use your single-organization Enterprise Admin API key for the groups available to your organization, and a cross-organization key when you need the complete set.